**Questions and answers: keeping search and web results small for Claude**

*Our retrieval tool splits a question into sub-queries and prints one list for each. The same passage shows up three times. What should it print?*
Print each passage once within that search result and tag it with the queries that returned it. Keep the label by which the model cites the passage. If repeats make up only a small share of input tokens, the change is not worth making.

*Can we write "already shown above" where the repeat used to be?*
No. Given a pointer like that, the model may run the search again or drop facts that it needed. A single copy tagged with all of its queries is the form to use.

*Should we also clean up results from previous turns of the conversation?*
Leave them as they are. The deduplication applies inside one search result.

*Fetched web pages bring in a lot of boilerplate. Does the Claude API help with that?*
Yes. Dynamic filtering in the web fetch tool keeps boilerplate out of the context, which lowers input tokens.

*The agent makes several tool calls in a chain, and we care only about the end result. Must each intermediate result be billed as context?*
Programmatic tool calling fits this case. It runs the calls from code, and only the filtered result enters Claude's context. Its documentation reports 24% fewer input tokens on agentic search benchmarks, together with a higher score.

*How do we know that a change saved money?*
Measure cost per completed task against your eval. Published figures indicate direction and rough size, and they are not guarantees for a given project.